If your code builds Bedrock-shaped payloads and decodes AWS EventStream, plan on reworking both pieces before it can talk to Claude Platform on AWS. The destination uses the Messages API format for request and response shapes, and its streams arrive over server-sent events (SSE), just as they do on the Claude API. This work falls on teams whose starting point is `bedrock-runtime`, the Amazon Bedrock integration that exposes the InvokeModel and Converse APIs.